"Non-binder" is a presumption for the decoys in Binder Gauntlet's back-test, because the page's authors know of no assay of any of them against PD-L1. The eleven format-matched decoys fall into two groups. Ubiquitin, protein G B1 domain, α3D and Top7 are folded proteins without a binding role. Neoleukin-2/15 (a de novo interleukin-2 mimetic), an anti-CTLA-4 anticalin, the anti-HER2 affibody ZHER2:342, the anti-HER2 DARPin H10-2-G, an anti-EGFR adnectin, brolucizumab (a single-chain Fv) and one caplacizumab single domain bind other targets.